People take up a tool when someone they trust shows it solving a real problem, according to Miro's Influencer Marketing Manager. For that reason she brought her team in ahead of launch, giving them a recorded walkthrough of the project in the form of a Miro talktrack and a trial run on mock content. Nicole Judson described these steps in a Q&A with Anthropic, advising that the future users of a Claude Cowork workflow should take part in setting it up.